**I've shipped captions on other platforms, but I'm new to Zoom's Video SDK on Windows. How does it label partial versus finished text?**

The Windows Video SDK live transcription guide in the partner-built Zoom plugin (anthropics/knowledge-work-plugins repository) lists three message types:

| Type | Meaning |
|---|---|
| `ZoomVideoSDKLiveTranscriptionOperationType_N` | Interim result, which may change |
| `ZoomVideoSDKLiveTranscriptionOperationType_Complete` | Final result |
| `ZoomVideoSDKLiveTranscriptionOperationType_Update` | Update to a previous result |

You read the type with `getMessageType()` on the `ILiveTranscriptionMessageInfo` object that describes each caption. The guide's sample code treats a message as final only when its type is the `Complete` value:

```cpp
msg.isFinal = (info->getMessageType() == 
               ZoomVideoSDKLiveTranscriptionOperationType_Complete);
```

Under that check, both interim and updated messages leave `isFinal` false.